**Q: Short version, please: my Claude agent loop might never terminate. Is counting API calls in my code and bailing out enough?**

It ends the loop, but crudely. A cap on calls per task is enforced by your application, and the model can't see it, so a run that hits the cap ends with no answer. Pair it with a last-call message: on the turn before the cap, tell the model that its next call is its last, so that it answers before the cutoff. Set the cap above what healthy tasks need, and check your eval, because pressure to finish can cost quality. Check the target model's migration guidance before adding the message, since some models read harness text inside or straight after a tool result as a possible prompt injection.